**Q: What do our users' machines need installed before Claude Desktop SSH remote sessions will work? Is any old ssh fine?**

A: An old version may not be enough. Every device that uses SSH remote sessions in Claude Desktop needs the OpenSSH client, which means both the `ssh` and `ssh-keygen` programs. For that client to make the connection to the host, it must be OpenSSH 7.6 or later. Windows is stricter: Windows devices need a version newer than 7.6, so the 7.6 minimum shouldn't be treated as sufficient for a Windows fleet. Check for both programs on each device, because `ssh` alone doesn't meet the requirement.